Grace, a brand manager at an outdoor gear company, pasted her entire brand book into the main file of the folder she gives Claude. She also moved her most important rule, never to stretch the logo, into a separate skill, and she never mentioned where the logo files live.

In a design system for Claude Desktop on third-party (3P), `README.md` describes the brand in words: voice, look, and the rules that always apply. Claude reads the whole file every time, so Grace should cut it down to something short. Claude also finds the other files through `README.md`, so she should name each by its path, such as `tokens.json` or `fonts/AcmeSans-Bold.woff2`.

The file can list skills for Claude to follow, but Claude may not always use them. The logo rule therefore belongs in `README.md` itself.